**Q: I'd like to contribute to an MCP SDK but have never read the code. I assumed `help wanted` and `good first issue` were basically the same invitation. Can I grab either?**

The two labels address different audiences. In Model Context Protocol (MCP) SDK repositories, `good first issue` marks an issue that is good for newcomers. `help wanted` marks one where contributions are welcome from people who are already familiar with the codebase.

Since you haven't read the code yet, filter for `good first issue`. The `help wanted` list suits you better once you know your way around the repository. Both are status labels from a fixed set of five, with one picked per issue, and the names are exactly the same in every MCP SDK repository, so the same search works across them.